**`budget_reached` on a Claude Managed Agents session: is that fatal? I assumed I'd have to start a new session and redo the research.**

It's a pause, and the same session can resume. `budget_reached` means the session has stopped at its budget, and you resume it by changing the session's budget or by removing the budget altogether.

Sending more messages won't get it moving. A session that is `running` or `idle` normally queues what you send and processes it in order, but one paused at its budget accepts only settle events. Deal with the budget first, and send your next instruction after that.